**Why the second model's input includes earlier text**

Someone auditing a streamed Claude API request notices that the fallback model's `input_tokens` account for words the first model had already written before it declined. This is expected. In a stream, that text is counted once for the model that produced it, under `output_tokens`, and a second time for the model that took over, as input. The double count is a rule of server-side fallback, available in beta on the Claude API and Claude Models on Google Cloud (Anthropic managed).